Weak reception at a reception venue cut off a best man's toast mid-sentence in a wedding-speech app built on `claude-opus-4-8`. The backend saved the three paragraphs that had streamed in, and the developer now needs wording for the follow-up request.

Claude 4.6 and later models take the recovery instruction as a user message in a new Messages API request. A sample prompt for it reads:

```text
Your previous response was interrupted and ended with [previous_response]. Continue from where you left off.
```

Replace `[previous_response]` with the saved paragraphs, send the request with streaming on, and receive the rest of the toast. The prompt carries both things the continuation needs: the partial text and the instruction to go on. Claude 4.5 and earlier models instead get the partial text as the start of an assistant message, and streams with structured outputs or strict tools are re-sent whole rather than continued.